The morning after a colleague revised the company's Claude Code settings file, a help desk technician gets the same ticket from several analysts: not a single Cowork task will start in Claude Desktop.

One key to check is `allowedProviders`, a Claude Code managed setting. Cowork (local mode) runs Claude Code on the member's computer, so Claude Code's managed settings govern Cowork tasks too. When the `allowedProviders` list includes `anthropic`, Cowork tasks start as usual. When `anthropic` is missing from the list, no Cowork task starts.

The technician should open the `managed-settings.json` file on an affected computer, or the Claude Code policy in the device management tool, and put `anthropic` in the list. Those are the sources Cowork tasks read, since they never receive server-managed settings. The key stops applying to Cowork if the Claude Desktop policy sets `requireCoworkFullVmSandbox` to `true`.